**Two places a secret can enter a request recording**

Secrets reach a recorded Claude API request through headers or through the body. Headers are simple when diagnosing preserved thinking on Claude Fable 5.2 or a similar model: keep `anthropic-beta` alone, which excludes `Authorization` and `x-api-key`. The body is harder. The check that validates earlier `thinking` blocks compares an MCP connector's tools too, and the server credential goes out again on replay in the form the harness used. Make that value test-scoped during recording and rotate it afterwards. The field in question is `authorization_token`.